**Am I right that World Wide Technology chose Claude partly because engineers and non-engineers could share the same toolset?**

Yes, that was one of two reasons in Anthropic's case study of World Wide Technology (WWT). The first was the kind of work Claude could take on: acting as an agent that carries a task through many steps. The second was that the same capability could reach everyone else in the company. Claude Code gave engineers an agent for building software, while Claude gave sellers, sales operations and every other team an agent for their own work. WWT could therefore put one set of tools in front of engineers and business teams alike and govern access to company data in one place.